When a Claude Agent SDK rule in `allowed_tools` or `disallowed_tools` needs to target a folder inside the session's working directory, the pattern starts with one slash: `Edit(/secrets/**)` matches that directory's `secrets` folder, not a top-level folder on disk. Targeting an absolute location takes one more character. To reach `/secrets` itself, the rule is written `Edit(//secrets/**)`, because the `//` prefix is what makes a path pattern absolute in these options.